**Prompt chaining with Claude**

Prompt chaining is the practice of breaking a complex task into smaller, more manageable subtasks that Claude handles individually. It improves accuracy and consistency because each subtask gets Claude's full attention, which reduces errors compared with doing everything at once. Two reference answers in the evaluation set of the Claude Cookbook retrieval augmented generation guide, published July 2, 2024, give this explanation. They state it as general prompting guidance from that date and do not tie it to a particular Claude model version.